Priya runs operations for a chain of bakeries, and her team keeps asking her the same kinds of questions about sales and stock. She wants something that can answer those data questions, but she would like to see it work on sample material before she points it at the company's real numbers.

The Analytics Agent plugin fits both stages. It is made by Atlan and listed in the Claude marketplace under two categories, Data and Databases. Its purpose is to build an agent that answers a user's data questions, and it can do this either on a demo or on the user's own data. Priya can find it under either category, use the "Add to Claude" link on its listing, try the demo first, and build on the bakery data afterward.